**Q: Security wants evidence from our Claude Enterprise MCP tunnel breach, but the cleanup calls for deleting the keys. How do we satisfy both?**

Do it in order. If your security team needs evidence, first put one copy of the stored credentials in encrypted offline storage, and keep that copy. Only then start deleting.

The deletion covers more than the live credentials of the install. It includes your own certificate authority (CA), if you deployed one, and each other backup. Backups of these credentials are deleted once no install uses the CA. The evidence copy is the single exception and stays in its offline storage after the rest is gone. If your security team needs no evidence, there is no copy to make.